Users who are mid-conversation when a new build goes live should not receive the build's revised prompt. Their Claude API conversations were cached against the old text, so new text costs them one cold cache miss; where the preserved-thinking check is enforced, their requests are also rejected until the thinking blocks are dropped. Shortening a prompt by relocating content counts as a revision too. The fix is to store each conversation's original `system` and `tools` bytes, keep sending those, and reserve the updated bytes for conversations that begin after the deploy.